**Two teammates disagree: one says MCP credentials for Claude Managed Agents belong on the agent, the other says on the session. Who's right?**

The second teammate. Managed Agents divides MCP (Model Context Protocol) setup between two objects. The agent, the reusable definition made with `client.beta.agents.create`, names the server in `mcp_servers` and holds no authentication for it. Credentials for the server's URL are stored in a vault, and each session attaches the vault or vaults it needs through `vault_ids`. In the TypeScript SDK (beta namespace), the session side looks like this:

```typescript
const session = await client.beta.sessions.create({
  agent: agent.id,
  environment_id: environment.id,
  async_tools: { type: "enabled" },
  vault_ids: [vault.id],
});
```

Here `agent` already declares the MCP server, and `vault` is an existing vault containing credentials for that server's URL.